Vatsal Kaushik, a member of Gumroad's customer support team, described a specific way Claude helped support staff write code. In Anthropic's Gumroad case study, where the chosen model was Claude 3.5 Sonnet, he said Claude is "quite accurate at locating the appropriate files and sections of the codebase that require editing." He added that this saves a lot of time for customer supporters who lack the contextual knowledge of engineers when dealing with an evolved codebase.